**Admin API key refused when removing a service account from a workspace**

*I assumed my Admin API key covers anything under `/v1/organizations`. But I can't get it to remove a service account from a workspace. Did I copy the key wrong?*

The credential type is the problem. The Claude API's Delete Service Account Workspace Member endpoint, `DELETE /v1/organizations/workspaces/{workspace_id}/service_accounts/{service_account_id}`, does not accept Admin API keys at all. It needs an OAuth access token carrying the `org:admin` scope. Get that token from `ant auth login --scope org:admin` or from a workload identity federation rule, then pass it as the bearer value in the `Authorization` header in place of the key.